An organization that already holds 400 or more Claude Tag Bundles cannot add another through the Create Bundle endpoint, which is a beta part of the Claude Tag API. Bundles are named sets of connectors, Plugins, repositories, credentials, and domains for Claude to use in Slack. At that count the request fails with HTTP status 400, and the error code that reports the limit is `bundle_limit_exceeded`.